**What `ant apply` reads and what it changes (Claude Managed Agents)**

The `ant` CLI's `apply` command takes definition files for Claude Managed Agents and syncs them to the platform. An agent is written as `agents/<name>.md`, with YAML frontmatter (`name`, `model`, `tools`, `mcp_servers`, `skills`) and the system prompt as the Markdown body. Its sandbox environment is written as `environments/<name>.yaml`. Because both are ordinary files, they can be kept under version control.

```sh
ant apply agents/<name>.md environments/<name>.yaml
```

The command asks, then creates the resources, and running it again after an edit updates them. If `ant --version` reports a release older than 2.18.0, upgrade first.